# Tutorial: product descriptions from a PHP script with Claude Sonnet 5 on Amazon Bedrock

An online shop wants a one-line description for each new item. This script gets one from Claude Sonnet 5 through Claude in Amazon Bedrock, which offers the Messages API on the `bedrock-mantle` endpoint.

Install the PHP SDK together with the AWS SDK:

```bash
composer require anthropic-ai/sdk aws/aws-sdk-php
```

Then create the client and send the request:

```php
use Anthropic\Bedrock\MantleClient;

$client = new MantleClient(awsRegion: 'us-east-1');

$message = $client->messages->create(
    model: 'anthropic.claude-sonnet-5',
    maxTokens: 1024,
    messages: [
        ['role' => 'user', 'content' => 'Describe a ceramic teapot in one line.'],
    ],
);

echo array_find($message->content, fn ($block) => $block->type === 'text')->text;
```

**The client.** `MantleClient` is PHP's entry point for signing requests with SigV4, the AWS request-signing scheme. Services in other languages have their own equivalents: `Anthropic::BedrockMantleClient` for Ruby, `bedrock.NewMantleClient()` for Go, `BedrockMantleBackend` for Java, `AnthropicBedrockMantleClient` for C# and `bedrock_mantle::Client` for Rust.

**The model string.** The leading `anthropic.` is a provider prefix that belongs to every model ID on this endpoint. Claude Fable 5.1, for instance, is `anthropic.claude-fable-5-1`.

**The reply.** `$message->content` holds content blocks, and `array_find` picks the first one whose `type` is `'text'`.

Claude Sonnet 5 is marked Open, meaning that it is open to all Amazon Bedrock customers. To compare output, swap in one of the other five Open models: Fable 5.1, Fable 5 (`anthropic.claude-fable-5`), Opus 4.8 (`anthropic.claude-opus-4-8`), Opus 4.7 (`anthropic.claude-opus-4-7`) or Haiku 4.5 (`anthropic.claude-haiku-4-5`).